"Where do the per-action settings go?" asks a developer building a campsite availability watcher. The first draft listed each browsing action as its own tool so that each could be adjusted separately.

The browser use tool on the Claude API is one entry, and its individual actions, called members, are tuned through that entry's `configs` object. Each key is a member name. Each value accepts `enabled`, which controls whether Claude is offered the member, and `defer_loading`, which defers the toolset's definition for tool search and must resolve to the same value on every enabled member. Omitted members keep their defaults, so only changes are listed:

```json
{
  "type": "browser_toolset_20260801",
  "configs": {
    "read_console": { "enabled": true },
    "hold_key": { "enabled": false }
  }
}
```

Besides `type` and `configs`, the entry accepts `cache_control` and `allowed_callers`. The rules these fields share with the computer use toolset are the client toolset rules.